**Q: I'm writing the branching logic for a Slack ID lookup in the Claude Tag API. What outcomes should I handle, and does an empty result mean there's no record?**

With all Slack ID filters supplied (`slack_workspace_id` for List Slack Workspaces, plus `slack_channel_id` for List Slack Channels), this beta, Claude Enterprise-only API gives one of three results:

* **One item:** The channel or workspace is set up, so Claude Tag holds a settings record for it.
* **An empty list:** Nothing is set up under those IDs.
* **`404`:** The workspace isn't yours, or it is an Enterprise Grid workspace that isn't set up.

An empty list isn't always proof that no record exists. A channel shared with a whole Grid might be stored under the Grid's ID.